**Computer toolset screenshots influence what Claude does next**

The computer toolset, in beta in the Claude Python and TypeScript SDKs, shows Claude the desktop, and what appears there steers the next action on supported models such as `claude-opus-5-6`. A page or a notification can attempt to make Claude type into the wrong window or set off an action with real effects. Regard all on-screen content as untrusted, window titles and clipboard text included. Your code should neither run it nor pass it along unchecked.